"Claude is unavailable for this document" appears in Claude for Excel, PowerPoint, and Word when the document has a Microsoft Purview sensitivity label that the organization blocks. The user can switch to a different document or ask the admin. A second message, "Restricted by your organization's access policy and not uploaded", concerns attachments: the attached file has a blocked label, or its label cannot be read, and the remedy is to attach a different file. Both come from sensitivity label blocking, an Enterprise plan feature.